October 23 and November 12 are the dates of two updates that Anthropic appended to an announcement first published on September 16, 2026. The earlier one reported general availability for Claude Enterprise, and the later one reported general availability for Claude Team, so Enterprise came before Team. What became available on those plans was the unified Claude experience, in which chat and Claude Cowork are combined into one Claude.